**Q: Why is the conversation column in Claude Desktop's Code tab narrower for me, while my coworker's looks the same as before?**

Claude Desktop v1.19367.0 (2026-07-07) changed the default width of the Code transcript and the composer (the message box) to a narrower, more readable column. Only the default moved: a width already chosen in Settings → Appearance is preserved. That can explain the difference between you two. If your coworker had picked a width there earlier, the update kept it, while someone on the default got the narrower column. Settings → Appearance is where the width is chosen if you prefer another one.